Tineo is a travel-planning service that appears as a plugin in the Claude marketplace. After a user connects it, Claude can be used to review the user's trips, flights, hotels and activities, and to add or update itinerary details. Those updates apply to the itinerary kept in Tineo and do not alter reservations held with travel providers. Using the plugin requires a Tineo account.